`installation_settings` is the path segment in the Claude Enterprise Plugins API that governs who can use an organization-owned plugin. `GET /v1/organizations/plugins/{plugin_id}/installation_settings` reads the current settings. `POST /v1/organizations/plugins/{plugin_id}/installation_settings/{target}` sets one, either for the whole organization or for a single group. `DELETE /v1/organizations/plugins/{plugin_id}/installation_settings/{target}` removes a setting of either kind.